**Briefing for Team Leads: The BoldTrail Plugin for Claude**

*Purpose.* This briefing covers what the BoldTrail plugin, which connects Claude to a BoldTrail account, can see and do for a member of a real estate team.

*Access.* Visibility follows the signed-in user. The plugin recognizes only those contacts, offices and records tied to that user's BoldTrail account and role. Whatever it does, such as creating a task or booking an appointment, is performed as that user.

*Spotting intent.* A user can ask which contacts are signaling interest in buying or selling. The plugin reports hot leads and new registrations, property views, questions, and showing or valuation requests.

*Managing the day.* Tasks can be created and completed through Claude, and appointments can be booked with contacts. On request, the plugin also gives a brief to-do list for the day, ordered by priority. Its listed tools include `createTask`, `completeTask`, `getTasks`, `getAppointments` and `coach`.

*Shared leads and offices.* Ponds are shared lead pools in BoldTrail. The pond tools are `createPond`, `listPonds`, `getPondContacts` and `getNonPondContacts`, while `listOffices` and `getOfficeMembers` cover offices and their members.

*Search alerts.* Four listed tools relate to a contact's property search alerts: `createSearchAlert`, `getSearchAlerts`, `deleteSearchAlert` and `goToSearchAlertsPage`.

*What this means for a team.* Because results depend on account and role, what Claude returns for one team member reflects that member's own access in BoldTrail.